**Champions and sustainable adoption of Claude**

Trained champions are the team members who carry Claude adoption forward in the Expansion phase, the final phase of a Claude for nonprofits rollout. They become the peer support network that scales organizational impact as AI becomes embedded in role expectations rather than remaining optional. The admin guide defines sustainable adoption in these terms: it means building internal expertise.